**Q: Can I hand a stored Claude Opus 5.6 conversation from our staging org to our production org and carry on with it?**

Not with its reasoning intact, unless the two are linked. Claude Opus 5.6's thinking blocks, which hold the model's reasoning from earlier turns, work only in the account that produced them or in a linked account. Anywhere else, the API drops them. On the Claude API, an account here means an organization.

If you operate several accounts, replay each stored conversation through the one that originally ran it. When you do need to move conversations between organizations that you own, such as staging and production, ask your account team about linking them.